An existing CMEK, or customer-managed encryption key, says nothing certain about Access Transparency. Attaching a key can turn on this feature, which records views of covered content by Anthropic personnel, but an organization that already has a key attached might still have it off. The way to check is to contact the organization's Anthropic account representative.